`canUseTool`, the permission callback in the Claude Agent SDK for TypeScript, took on a new case in version 0.3.323. The case arises when a `PreToolUse` hook, which runs ahead of a tool call, has allowed the call and the tool's permission check then fails with an error. From that release, the call went to `canUseTool`. When the app supplies no callback, the call is refused.